On a Linux or macOS machine, the Anthropic SDK finds its profile files under `~/.config/anthropic`, while on Windows it uses `%APPDATA%\Anthropic`. A developer who wants those named configuration files to live somewhere else can point the SDK at a different configuration directory. The variable for that is `ANTHROPIC_CONFIG_DIR`, which the SDK checks before either platform path.